**Q: If a partner opens our claude-for-legal tabular review months from now, can they tell what questions were put to each document?**

They can, from the `_schema` sheet. The Excel Output Spec of the tabular-review skill in Anthropic's corporate-legal plugin makes this the workbook's third sheet and fills it with the column definitions from `.review-schema.yaml`. Each column gets one row showing its id, label, type, options and prompt. The purpose is to make the file self-documenting; in the spec's words, "A partner who opens it six months later can see exactly what was asked."